A mixture of classifiers is an option to consider for Claude ticket routing with 20+ intent categories. Instead of one prompt covering all classes, the intents are organized in a taxonomic tree, and a series of classifiers is created at every level of that tree. Tickets are then routed in a cascade from broad categories toward specific ones. The motivation is prompt size: as classes multiply, so do the examples required, and a single prompt can become unwieldy.